Imagine importing a transcript from another account and continuing it on Claude Opus 5, with every message unchanged. No error comes back, yet the model may answer without part of the earlier reasoning. One cause is the producing account's standing: once that account stops being in good standing, the Claude API can omit the `thinking` blocks it generated. The issue is where the block came from, so repairing how the harness handles history won't restore it. Requests to Claude Opus 5.5 and 5.6, Claude Sonnet 5.5 and 5.6, Claude Haiku 5.5, and Claude Fable or Claude Mythos models are exposed in the same way.